**Q: My Claude Agent SDK agent runs fine in Docker. If I move to Kubernetes later, won't I have to repackage it and change how clients call it?**

You don't have to, if you follow the approach in the Claude Cookbook recipe "Hosting your agent" (May 2026). That Claude Agent SDK recipe deploys one research agent through three tiers of operational maturity: Docker, Modal, and Kubernetes.

Two things stay constant at every tier: the container image and the HTTP interface. The image you run under Docker is the one deployed on Modal and on Kubernetes, and callers reach it through the same interface each time. The research agent itself comes from the Cookbook's notebook 00, and the recipe's authors are Kevin Tang and Anav Sharma.